# Teacher plan and student worksheets compared

The social studies templates of `k12-lesson-differentiation`, a skill in Anthropic's k12-teacher-skills repository, divide a tiered lesson between one teacher plan and three worksheets (`worksheet_group_a`, `worksheet_group_b`, `worksheet_group_c`). Content from `shared`, the store common to all tiers, reaches both.

| Topic | Teacher plan | Worksheets |
|---|---|---|
| Top of page | Verbatim standard, grade, state, duration, discipline (history, civics, geography or economics) | Group name, lesson title, name and date |
| Universal supports | Learner-needs line describing specified needs, or else "UDL defaults applied — sentence supports and vocabulary support across all tiers." | Glossary, sentence stems, anchor task and open-ended reflective prompt on all three (rubric O5) |
| Anchor task | `from_shared: anchor_activity` plus one teacher-only line on when to deploy it and why it requires disciplinary reasoning | The same task under "If you finish early" |
| Teacher reasoning | Included | No teacher notes, look-fors or rationale |

Consistency across tiers is handled differently in each document. In the plan, one learning objective preserved from the original lesson applies to all tiers, and the Differentiation Overview (one paragraph, 3 sentences at most) names the approach, source complexity entry point, primary scaffold type and the shared essential question, citing standards by code with a gist of up to 10 words. On the worksheets, common elements match because they are pulled from `shared`. Students see the stems "This source shows ___ because ___. This matters because ___." and "My strategy was ______ because ______." The renderer lays out the `from_shared: vocabulary` pairs, so Claude is told never to type a pipe-character table into a `text` field.

Placement details belong to the plan's Flexible Grouping section: current assignments, their basis (a prior sourcing task, an exit ticket, or a default profile when no diagnostic data exists) and a statement that groups are revisable after the formative check.